**Q: To take someone out of a Zoom Team Chat mention group I need the delete scope, and to add someone I need the write scope, right?**

A: Neither is right, because membership changes fall under the update scope. The granular OAuth scopes reference in the partner-built Zoom plugin for Claude (anthropics/knowledge-work-plugins) pairs three endpoints with `team_chat:update:mention_group` or `team_chat:update:mention_group:admin`: adding channel members to a mention group, removing channel mention group members, and updating a channel mention group's information. The write and delete scopes apply to the group itself. `team_chat:write:mention_group` goes with creating a channel mention group, and `team_chat:delete:mention_group` goes with deleting one.